**A colleague told me every cloud account link begins in Anthropic's Verification Portal, including the one for Enterprise Frontier Safeguards on Amazon Bedrock. Is that right?**

That case is an exception. To get Enterprise Frontier Safeguards (EFS) or zero data retention (ZDR) on Amazon Bedrock, you start the link from AWS and skip the standard linking steps in the Verification Portal. What you do next depends on the goal:

- **EFS:** follow the EFS setup procedure for Amazon Bedrock.
- **ZDR for your end customers:** follow the separate procedure for setting up ZDR for end customers.
- **ZDR for your company's own use:** ask your Anthropic account team how to start.